**Q: I've built plenty of chat apps, so I assume the road trip planner quickstart keeps its messages in a database behind some chat library. Which ones does it use?**

It uses neither. The road trip planner in anthropics/claude-quickstarts has no chat framework and no database, because the Claude Managed Agents session serves as the backend. The session's event log is the message list, and the transcript is simply `GET /v1/sessions/{id}/events`. Live tokens come from the session's SSE (server-sent events) tail. The agent remembers the conversation, and the browser holds one httpOnly cookie containing the session id.

Server code in the streaming path is limited to one piece: a thin proxy whose job is to keep the API key out of the browser.